**Attaching your own AWS KMS key on Claude Platform on AWS**

An organization on Claude Platform on AWS that brings its own AWS KMS key to a Workspace needs a single-Region key, and that Region has to be the Workspace's Region. If the key is outside the Workspace's AWS account, it cannot go on at creation; updating an active Workspace is the only way to attach it. Customer-managed encryption keys (CMEK) must be enabled for the organization, and the attachment can't be undone. The key is identified by its ARN, which is the value for `external_key_id`.